The count-and-remind pattern keeps Claude Fable 5.2 communicative on platforms that support mid-conversation system messages. It has four steps:

1. Set `display` to `"updates"` (beta, `thinking-display-updates-2026-08-18` header) or `"summarized"`.
2. Count consecutive tool-calling steps that have no `text` block and no `thinking` block with text.
3. After several in a row, append a reminder after the latest tool results as a turn-scoped system message with `clear_at: "next_user_message"` (beta, `mid-conversation-system-clear-at-2026-08-21` header).
4. Keep that reminder in `messages` on later requests.

```text
The user hasn't heard from you in a while: say in a few words what you're doing, then continue.
```